`FORCE_HYPERLINK` set to `false` turns hyperlinks off in Claude Code as of version 2.1.314, released October 30, 2026. Before that release the value turned hyperlinks on. The change covered two further values, `no` and `off`, which also switched from turning hyperlinks on to turning them off.

```
FORCE_HYPERLINK=false
FORCE_HYPERLINK=no
FORCE_HYPERLINK=off
```